**`max_items` in `anthropic_service_accounts`**

`max_items` is an optional Number argument of the `anthropic_service_accounts` data source in the Anthropic Terraform provider. It sets the maximum number of items to fetch. When the argument is unset, all items are fetched, and the value 0 behaves the same way: it means no limit, not an empty result. The example below fetches at most 25 service accounts.

```hcl
data "anthropic_service_accounts" "limited" {
  max_items = 25
}
```